**Drafting and maintaining a firm AI policy with Claude for Legal**

A firm that needs an AI usage policy can have one drafted from published model policies and adapted to its practice profile with `/ai-governance-legal:policy-starter`. Keeping that policy in step with actual practice is handled by `/ai-governance-legal:policy-monitor`. When a new AI regulation appears, `/ai-governance-legal:reg-gap-analysis` compares it with the team's governance posture. These commands come from Anthropic's Claude for Legal plugin `ai-governance-legal`, which also includes `matter-workspace` for practice-level matter workspaces and a `cold-start-interview` command.